**Will changing models throw away a warm cache?**

Switching models in Claude Code gives up the current model's prompt cache if that cache is still warm. A hook can check for this ahead of time: one input value says, as true or false, whether the cache is likely warm, and another states the main conversation's cache lifetime when the switch is requested, `"5m"` or `"1h"`. The first is named `prompt_cache_warm` and the second `cache_ttl`. Both reach hooks registered for PreModelSwitch, the event that precedes a user- or client-requested switch in Claude Code v2.1.251 and newer. The warmth flag expresses a likelihood rather than a certainty.